When a PHP developer needs the params for a Claude Managed Agents call, the name to search for starts with `BetaManagedAgents`, since Anthropic's PHP SDK puts that prefix on its Managed Agents parameter classes. Managed Agents support in this SDK is in beta, and the path to agents passes through `beta` on the client object:

```php
$client->beta->agents
```

Both the params and this path belong to the SDK kept in the `anthropic-sdk-php` repository under `github.com/anthropics/`.